**Q: Did Anthropic ever add a way to manage the IP allowlist programmatically? When?**

Yes. On Dec 9, 2026, Anthropic announced in the Claude changelog that the IP Allowlist API was available in beta. The announcement said that Claude Enterprise and Claude Console organizations could now manage their IP allowlist with the Admin API. An IP allowlist is an organization's list of permitted IP addresses, and the IP Allowlist API is the part of the Admin API that works with that list. The changelog entry was labeled Beta and tagged for two account types, Enterprise and API. Anthropic described the beta as open to eligible organizations and cautioned that the API may change during the beta.